**When a Claude API app can't use an MCP server's resources**

A company might publish its product manuals as resources (documents offered as data) on an MCP server, then build a Claude API app that answers customers' questions and needs those manuals. Whether Claude can read them depends on how the app connects. If its only path to the server is the beta MCP connector, resources are currently unavailable, because that route supports nothing but tools. The fix is to add a tool that returns the data, in this case a manual.